To keep the AWS and Anthropic request IDs next to the model's reply, a Python program on Claude Platform on AWS needs the response headers as well as the parsed message. This example gets all three from one call to `claude-opus-5-6`:

```python
from anthropic import AnthropicAWS

client = AnthropicAWS()

response = client.messages.with_raw_response.create(
    model="claude-opus-5-6",
    max_tokens=1024,
    messages=[{"role": "user", "content": "Hello!"}],
)

aws_id = response.headers.get("x-amzn-requestid")
anthropic_id = response.headers.get("request-id")
message = response.parse()

print(aws_id, anthropic_id, message.content)
```

The method that exposes the headers is `client.messages.with_raw_response.create`, used here on the beta `AnthropicAWS` client, and `response.parse()` supplies the message.